`backtests.md` is the back-tests page of Binder Gauntlet, a skill for designing and checking de novo miniprotein binders in Anthropic's anthropics/life-sciences repository. Every value on it is computed: structure-predictor confidence, and descriptors calculated from sequences and structures, for public reference proteins only. The page states that none of it is a binding, expression, stability or safety measurement and that no reference protein was assayed for it. It also contains no design from any session; results from real runs are kept in `example-run/` and `evals/`.